**We have a Claude Console account for our API work. I assumed any org admin could call `GET /v1/organizations/plugins`. Is that right?**

No. List Plugins (`GET /v1/organizations/plugins`) is part of the Plugins API, and that API is offered to Claude Enterprise organizations only. A Claude Platform organization, the kind you manage in Claude Console, doesn't have access to it. There is a second exclusion too: organizations with HIPAA readiness enabled can't use the Plugins API either. To list Plugins, you need an organization on Claude Enterprise that does not have HIPAA readiness turned on, along with a key that carries one of the accepted scopes.